Tuning a Claude API task budget (a beta token allowance that supported models see and pace against) takes three moves: record per-task token spend with no budget set, adopt the 99th percentile as the first value, then test higher and lower values. Anthropic's coding measurements show what to expect from lower ones. Pass rate dropped a few points while cost per task dropped by a much larger share, and the loss in pass rate grew as the budget got tighter.